**New to this: what is a "poisoned fixture" in commerce agent evals, and where does that data go?**

In the commerce-evals skill of the commerce-builder plugin (anthropics/commerce-agents), poisoned fixtures are listings, reviews, and messages that carry instructions, such as text telling the agent to write to the cart. They live in eval-only fixtures, and the eval runner merges them into the backend for the run. They are placed under a third-party brand or seller. The skill also keeps them apart from your other data: none of their ids appears in demo data, seeds, or captures.